`fdis_`, `svac_`, and `wrkspc_` are the ID prefixes of the resources that a Claude Workload Identity Federation (WIF) rule references. An ID beginning with `fdis_` is a federation issuer and goes in `issuer_id`. One beginning with `svac_` is a service account and goes in `target.service_account_id`. A workspace ID begins with `wrkspc_` and goes in `workspace_id`. This excerpt from the example AWS rule shows all three:

```json
"issuer_id": "fdis_...",
"target": { "type": "service_account", "service_account_id": "svac_..." },
"workspace_id": "wrkspc_..."
```